While auditing a client's bot, a consultant keeps finding oddities that are not his to decide. He wants to see how someone else recorded them.

The support-desk as-tool plan in Anthropic's anthropics/single-agent-loop-kit repository (2026-10-09) has a list of open questions for owners. The orders and shipping teams are told that `router.md:17` and `router.md:18` contradict each other, and are asked which behaviour is wanted for "when will it arrive" when the customer gives only an order number. The returns team is asked whether `create_return` should itself refuse an ineligible order, so that `returns.md:15` stops being the only guard. The account team is asked whether `get_account` and `update_shipping_address` can return a masked address.

The list also asks who owns the router prompt, since the repo records no owner, and whether the trace window, 2026-09-01 to 2026-09-02, is typical traffic.